Emailing someone an invitation to take a role, such as accountable officer, in an organization's verification program leaves an entry in Anthropic's Compliance API activity feed (`GET /v1/compliance/activities`). The entry reports the role as `"accountable_officer"` or `"unspecified"` in its `role` field, a set that may grow over time, and points to the program through `program_slug`. Entries of this kind have the type `verification_program_role_invite_sent`.